Field technicians at a utilities contractor ask whether they may use Claude on their phones. Nadia manages the device fleet and wants to see what the organization currently permits before she replies.

The Claude Compliance API splits the admin setting "Mobile app restriction" into two booleans in the response of `GET /v1/compliance/organizations/{organization_id}/settings`. The first, `public_mobile_apps_enabled`, reports whether the organization allows Claude's mobile apps, such as Claude for iOS and Claude for Android. That value does not apply to Claude for Intune. The second, `managed_mobile_apps_enabled`, reports whether the organization allows Claude for Intune.

Nadia should read both, since the first says nothing about the Intune app. She should also be careful with a true value for `managed_mobile_apps_enabled`, because it means the app is allowed and not that it has been set up.